# The conversation between Claude and a desktop

Computer use on the Claude API is an exchange of requests and results. The model asks for actions, and the developer's application performs them. Adding `{"type": "computer_toolset_20260801"}` to the `tools` array of a Messages API request starts the arrangement, with no beta header. That single entry supplies 17 member tools, each an individual action such as `screenshot`, `left_click`, `type` or `zoom`. The toolset isn't currently available in Claude Managed Agents.

A model such as `claude-opus-5-6` signals that it wants to act by ending its response with a `stop_reason` of `tool_use`. At least one `tool_use` block accompanies that signal. The block names a member, labels itself with `"toolset_name": "computer"`, and holds its arguments in `input`:

```json
{
  "type": "tool_use",
  "id": "toolu_01WkoTUvSHDzTBu2xnGk8Ep8",
  "name": "left_click",
  "toolset_name": "computer",
  "input": { "coordinate": [512, 742] }
}
```

Arguments vary by member. A `type` call might carry `{"text": "pictures of cats"}`, and a `screenshot` call can carry just `{}`.

Replies vary as well. Two members, `screenshot` and `zoom`, call for a picture, which goes in the result's `content` in a form like `{"type": "image", "source": {"type": "base64", "media_type": "image/png", "data": "..."}}`. The `cursor_position` member reports its coordinates as text. For the others, a brief acknowledgment like `[{"type": "text", "text": "OK"}]` suffices.

The repetition of this exchange is called the agent loop. The application runs the calls, returns results and calls the API again, without waiting on the user. The model examines each set of results, and it either stops with `tool_use` again to request more actions or, when the task is complete, returns a text response.